**Stripping every thinking block from my Claude tool loop produced no error, so that's safe, right?**

A missing error doesn't make it harmless. When all the thinking blocks are removed from the assistant message that precedes a tool result, Claude loses the reasoning that led to its call, even if the Claude API accepts the request.

Partial changes fail more visibly. Within a run of thinking blocks, editing a block, changing the order, or removing only some of them gets a 400 error. A filter that keeps `thinking` blocks but discards `redacted_thinking` blocks leaves the turn incomplete, and that can return a 400 error too. Only an unchanged message lets Claude continue from its reasoning, so pass the assistant message back as you received it.